**Which parts of a Claude Academy course actually work inside the card, and which send me elsewhere?**

With the Claude Academy connector, items from Anthropic's learning site can appear as an interactive card in apps that support it. Most exercises run directly in that card, provided you use a recent version of the Claude desktop app or a recent version of Chrome on a computer. Four kinds of content open outside the card instead: videos, quizzes, quick checks, and members-only lessons. In practice, working through a course in the desktop app lets you do most exercises in place, but a video or a quiz takes you out of the card to complete it.